Scheduled re-warms of the Claude prompt cache, which are `max_tokens: 0` requests repeated on an interval, serve one situation: traffic with gaps longer than the TTL, the lifetime of a cache entry. Real requests arriving more often than every 5 minutes keep the cache warm unaided, so no interval job should be added. Bursty traffic with long idle gaps has two choices: re-warm just under the TTL, or switch to `ttl: "1h"` and re-warm less often.